**I'd like `/init` in Claude Code to ask me questions and show me its plan before it writes anything. Is there a mode for that?**

There is. The `/init` command normally generates a starting CLAUDE.md instruction file automatically, but setting the environment variable `CLAUDE_CODE_NEW_INIT` to `1` before you run it switches to an interactive multi-phase flow. Set the variable in your shell or in the `env` block of a settings file:

```
export CLAUDE_CODE_NEW_INIT=1
```

With it set, `/init` asks which artifacts to set up: CLAUDE.md files, skills and hooks. Next it explores your codebase with a subagent, fills gaps through follow-up questions, and presents a reviewable proposal before writing any files. You can leave the variable set, because it only changes how `/init` runs.